"Paste a link or a doc, or give me the short version" is the standard request whenever a setup answer would run past one sentence. It exists so that users need not retype material they have likely written already, including playbooks, handbooks, style guides, escalation matrices, jurisdiction lists, matter portfolios and company descriptions. Recall from memory comes second to a link or paste. Claude is given this wording by the `cold-start-interview` skill in the corporate-legal plugin of Anthropic's claude-for-legal repository.